Sometimes a turn yields no verdict on prompt cache misses simply because of timing: the Claude API serialized the response before cache diagnostics completed its comparison with the previous request. Very quick response starts can cause this. Code that logs cache problems should record such a turn as undecided and check the following turn for an answer. The pending state differs from a plain `null` in the `diagnostics` field, and it is recognized by the value `{"cache_miss_reason": null}`.